A lab technician manages a Windows PC used by three researchers. After a problem with an update, she decides to return Anthropic Sandbox Runtime (srt) to an earlier release.

Cleanup comes first. The newer release, setup version 3, keeps write grants on project directories between sessions. An older release's install does not know about those grants and leaves them in place, and under its token they would let any sandboxed command write those directories.

She either runs `windows-uninstall` with the newer release, or has each user who ran sandboxed sessions run the first command below. Only then does she install the older release. The second command lists, under `persistent_grants.roots`, the directories that still carry a grant.

```powershell
srt-win acl forget --all
srt-win user status
```